**Can I change output settings for one turn instead of the whole conversation?**

Yes, for some settings. In the beta Messages API (`POST /v1/messages`), a `role: "system"` message can carry its own `output_config`, and the fields there apply per turn. `effort` is one of them:

```json
{"role": "system", "output_config": {"effort": "high"}}
```

`format` is the exception. It remains top-level only, so it does not belong in a system message's `output_config`.

Watch the validation rule too. An empty `{}` is accepted when the message carries content, but a system message that has neither content nor any `output_config` fields is rejected. A message such as `{"role": "system", "output_config": {}}` therefore fails.